**Q: Which part of publishing a Sign in with Claude app should go on the schedule earliest?**

Put the domain proof early. When you publish an OAuth app for Sign in with Claude (beta), the Claude Console can ask you to add a DNS record that proves you control the app's domain, and a DNS change can take up to 48 hours to take effect. Leaving it for launch day can cost you two days.

You don't have to begin a submission to see the record. The app's page has a checklist with a **Prove your domain** step, where you can set the homepage and get the record in advance. Do that well before the date when the app needs to be live.